Request signing, where a client computes a signature from its secret, does not work with an `environment_variable` vault credential in Claude Managed Agents. The client runs in the sandbox, and the sandbox holds only an opaque placeholder. The real secret is substituted at egress, after the signature has already been computed from the placeholder, so the service rejects the request. AWS SigV4 is one example of such a scheme.